A freight forwarder's on-call engineer finds that the company's installed SDK has no method for logging a Claude Enterprise (claude.ai) member out of all devices. She calls the URL by hand and gets 400, with a message naming a header value.

The Admin API's sign-out endpoint is in beta, and every request must carry its beta header. Over raw HTTP, the request has no body:

```http
POST https://api.anthropic.com/v1/organizations/users/user_01AbCdEfGhIjKlMnOpQrSt/sign_out
anthropic-beta: admin-user-sign-out-2026-10-08
```

The request also needs the `anthropic-version` header and an Enterprise Admin API key with the `write:members` scope.

Raw HTTP is the fallback for an SDK or `ant` CLI version that lacks the endpoint. Versions that include it send the beta header automatically. A successful call returns 200 with the member, who keeps their seat and role and can sign in again right away.